**Reference card: four shapes in a Claude Messages API tool exchange**

A single tool call with `claude-opus-5-6` passes through four structures. The Python snippets use the Anthropic SDK, where `response` is the first reply and `followup` is the second.

**1. Tool definition (written by the developer).** It has three fields: `name`, `description` and `input_schema`. The last is a JSON Schema object, with `"type": "object"`, `properties` and `required`, that describes the arguments Claude should pass.

```python
{
    "name": "create_calendar_event",
    "description": "Create a calendar event with attendees and optional recurrence.",
    "input_schema": {
        "type": "object",
        "properties": {"title": {"type": "string"}},
        "required": ["title"],
    },
}
```

The schema is shortened here to one property.

**2. `tool_use` block (returned by Claude).** It arrives in a response whose `stop_reason` is `"tool_use"`. The block holds the tool's `name`, a unique `id` for this call, and `input`, the structured arguments.

**3. `tool_result` block (sent by the developer).** It travels inside a message with the `user` role. Its `tool_use_id` has to equal the `id` from shape 2.

```python
tool_use = next(block for block in response.content if block.type == "tool_use")
result = {"event_id": "evt_123", "status": "created"}

{"role": "user", "content": [
    {"type": "tool_result", "tool_use_id": tool_use.id, "content": json.dumps(result)}
]}
```

**4. Final `text` block (returned by Claude).** When only one call was needed, the reply to the result has `stop_reason: "end_turn"` and carries the natural-language answer.

```python
final_text = next(block for block in followup.content if block.type == "text")
print(final_text.text)
```